**We're moving to Claude Haiku 5.5 and my manager blocked out a sprint for preserved-thinking work. How can I tell whether we need that sprint at all?**

Ask one question about your harness, the code that builds each Claude API request: between two requests of one conversation, does it change earlier turns, the system prompt or the tool list, even indirectly? Preserved thinking on Claude Haiku 5.5 compares exactly those parts with what each replayed `thinking` block's signature recorded. If none of them change, there is nothing to migrate and the sprint can go elsewhere. Before answering no, rule out indirect changes: different bytes behind a URL, an unpinned MCP tool list, or a proxy. Truncation, client-side compaction or a re-rendered system prompt each mean yes.